**Q: First week with Claude on AWS. What path do requests hit on the mantle endpoint, and what can I build beyond plain chat?**

Claude in Amazon Bedrock serves the Messages API at `/anthropic/v1/messages` on the `bedrock-mantle` endpoint. A basic call with the Ruby SDK looks like this:

```ruby
require "anthropic"

client = Anthropic::BedrockMantleClient.new(aws_region: "us-east-1")

message = client.messages.create(
  model: "anthropic.claude-opus-5-5",
  max_tokens: 1024,
  messages: [{role: "user", content: "Hello, Claude"}]
)
```

Beyond chat, the endpoint supports tool use, including the Bash, Browser use, Computer use, Memory, and Text editor tools. Thinking, citations, prompt caching, and structured outputs are available too. Resumable Messages is supported as a beta feature. Server-side tools such as web search and code execution are not available on `bedrock-mantle`.